A tool loop that ran cleanly on Claude Opus 5.5 can start returning 400 errors on Claude Opus 5.6. One cause is that the newer model more frequently calls both a server tool and a client tool in a single response. If the loop adds, for example, a `text` block to its answer to such a response, the Messages API rejects the request. Send back nothing except `tool_result` blocks in that case.